**Q: I'm an attorney and my PM colleague also set up the product-legal plugin. Am I right that our outputs will be labeled differently because of the role each of us picked?**

Yes. In the product-legal plugin from Anthropic's anthropics/claude-for-legal repository, the cold-start interview (the setup conversation) asks who uses the plugin day to day, and that answer feeds every skill's work-product header and output framing. The header is the label placed on what a skill produces. If you chose the lawyer or legal professional role, you get "ATTORNEY WORK PRODUCT." A product manager who chose a non-lawyer role gets research framing instead, along with attorney-review checkpoints before a launch clears. The role applies across all of the plugin's skills, not just one command.